Amazon Bedrock offers more than a way to call foundation models such as Anthropic's Claude models. Alongside model access, the fully managed service supplies a broad set of capabilities that developers need in order to build generative AI applications. Amazon Bedrock's capabilities are meant for building those applications with three qualities in particular: security, privacy, and responsible AI.